Should a file disappear for good when the agent removes its local copy? A museum's cataloguing tool faces this question: curators want to review the agent's tidying before allowing it. The tool runs Claude Managed Agents (beta) in a self-hosted sandbox, with artifact notes in a memory store that Anthropic holds and `EnvironmentWorker` syncs.

The delete-propagation option decides. It is `memory_sync_deletions` in Python, `memorySyncDeletions` in TypeScript and `MemorySyncDeletions` in Go.

| Value | Effect |
|---|---|
| `"enabled"` (default) | Deletes from the store once a later sync confirms the file is still gone |
| `"log_only"` | Runs the same checks and only logs what it would delete |
| `"disabled"` | Never deletes from the store |

The curators can audit with `"log_only"` before trusting `"enabled"`. No value affects uploads or downloads. Go uses `environments.MemorySyncDeletionsEnabled` (the zero value), `environments.MemorySyncDeletionsLogOnly` and a `Disabled` variant.